**`charts/tunnel` and the two tunnel images**

`charts/tunnel` is the Helm chart of a Claude Enterprise MCP tunnel release. It ships with `images/tunnel-gateway`, the proxy, and `images/tunnel-client`. All three live under `us-docker.pkg.dev/anthropic-public-registry`, and Anthropic's release workflow signs each of them. Since Helm, Argo CD, and Docker leave those signatures unchecked, check them yourself ahead of every install and every upgrade.